In her first week at a logistics company, Amara opens Claude Code and notices a plugin she never added. She tries to switch it off in the plugin list and can't.

The scope shown for it explains why. The **Installed** tab of Claude Code's `/plugin` panel can show plugins at **Managed** scope. Her organization installed those through managed settings, and on this tab she can't enable, disable, or uninstall them.

To check, Amara runs `/plugin` in a session, presses **Tab** to reach **Installed**, and looks for the plugin at **Managed** scope. If it's there, nothing is broken: the tab lists the plugin without letting her change its state. The plugins she installed herself appear on the same tab, where she can enable, disable, update, or uninstall them.